Elapsed time works as a cost and speed lever for Claude agents through two changes used together. First, tell the agent that time matters, either in the first `user` message or in the system prompt. Second, show it the elapsed time on every request. The agent then finishes sooner and costs less, though its score can fall by a few points, as Anthropic measured with Claude Opus 5.5 at `medium` effort. Check the score on your own tasks before adopting the changes.